**What's the checklist to get browser login going on a fresh self-hosted Claude Managed Agents server, and how often does it need doing?**

An administrator does it once, in three parts:

1. Set up single sign-on, including the terminal login for developers.
2. Serve the console over HTTPS.
3. Add the console's address to the terminal-login application in your identity provider.

The console is the webpage that the server serves at its API address. Until this setup exists, it tells visitors that logging in isn't set up on this server. To verify the result, open the console in a browser, click **Continue with SSO**, and sign in.